**Q: What does the grader actually return in the Claude Cookbook RAG guide's end-to-end eval? A score out of 10?**

There is no numeric score per question. In the "Retrieval augmented generation" guide (published July 2, 2024), a judge model compares the Generated Answer, which the RAG pipeline produced, with a reference called the Correct Answer. It replies in XML: a `<content>` block that holds an `<explanation>` of its reasoning and an `<is_correct>` value of true or false.

```xml
<content>
<explanation>The Generated Answer is correct. ...</explanation>
<is_correct>true</is_correct>
</content>
```

The recorded run used Claude 3 Haiku to generate answers and Claude 3.5 Sonnet as the judge, so expect different absolute results on current models.